**`AgentInfo.model` (TypeScript Agent SDK)**

`model` is the optional field on `AgentInfo`, the TypeScript Agent SDK type for a subagent that the Agent tool can invoke. It states which model the subagent uses. The value can be a model alias, a model ID, or `'inherit'`, which means the subagent runs on the parent's model. An `undefined` value is different from `'inherit'`: in that case Claude Code picks the model by following the subagent model order.

```typescript
type AgentInfo = {
  name: string;
  description: string;
  model?: string; // alias, model ID, or 'inherit'
};
```